Who should be on the call? A project lead at a hotel group is scheduling the session where Claude's stored data gets tied to a key from the group's own cloud. The concierge bot, the staff tools and a pilot project run on different Claude products, and she doesn't know whose permissions are enough.

Setting up customer-managed encryption keys (CMEK), which Anthropic uses to encrypt certain data at rest, requires a role that depends on the product:

- Claude Platform: Organization Admin
- Claude Platform on AWS: Admin
- Claude Models on Google Cloud (Anthropic managed): Claude Admin (`roles/claude.admin`)
- Claude Enterprise: Owner or Primary Owner

She matches each project to its product and invites someone who holds the listed role. CMEK is optional, so the group also contacts its Anthropic account team, which is how an eligible organization gets it turned on.